The operations lead at a small agency pastes task lists from the team's project management software into prompts every morning, because Claude can't check that software on its own. She asks a developer whether Claude could fetch the data when it needs it. Tool use on the Claude API is the fit: tools give Claude access to external data and actions in your systems. A tool is a function the developer defines and exposes, with a description of what it does and which inputs it takes. Claude decides when to call it, but Claude never executes it. The flow has three steps. Claude requests a tool call, the developer's code runs the function against the project management software, and the result goes back to Claude, which keeps going. The agency's own code is therefore what touches the project data.